Hiro maintains a Windows app that records language lessons in its own format. He already has three numbers per pixel from Zoom's raw frames and needs the arithmetic that yields red, green and blue.

The Zoom plugin's Windows Video SDK page includes a YUV420-to-RGB example for frames from the Zoom Video SDK's Raw Data Pipe. It uses ITU-R BT.601 conversion, done entirely in integers. First it offsets the samples, subtracting 16 from Y and 128 from each of U and V. It then multiplies by fixed coefficients, adds 128 and shifts right by 8:

```cpp
int C = Y - 16;
int D = U - 128;
int E = V - 128;

int R = (298 * C + 409 * E + 128) >> 8;
int G = (298 * C - 100 * D - 208 * E + 128) >> 8;
int B = (298 * C + 516 * D + 128) >> 8;
```

The example clamps these results to [0, 255] afterward.